To let Claude search the web, use bash, edit text and execute code from a Go program, list one union entry per tool in the Messages request. The Anthropic Go SDK's field names do not always mirror the struct names: bash pairs `OfBashTool20250124` with `ToolBash20250124Param`, and the text editor pairs `OfTextEditor20250728` with `ToolTextEditor20250728Param`. All entries have the type `anthropic.ToolUnionParam`.

```go
tools := []anthropic.ToolUnionParam{
    {OfCodeExecutionTool20260120: &anthropic.CodeExecutionTool20260120Param{}},
    {OfTextEditor20250728: &anthropic.ToolTextEditor20250728Param{}},
    {OfBashTool20250124: &anthropic.ToolBash20250124Param{}},
    {OfWebSearchTool20260318: &anthropic.WebSearchTool20260318Param{}},
}
```